A Set Workspace Rate Limits request in Claude Platform's Rate Limits API is safe to send again, because each entry either sets an absolute value or clears the override. Repeating this Python SDK call leaves requests per minute at 2,000 and input tokens per minute cleared. One risk remains: the repeat replaces any change another person made in between to those two limiter types.

```python
client = anthropic.Anthropic()

entry = client.organization.workspaces.rate_limits.update(
    "rlt_01NwFawrTvAijwqn8AjKVBPS",
    workspace_id="wrkspc_01JwQvzr7rXLA5AGx3HKfFUJ",
    limits=[
        {"type": "requests_per_minute", "value": 2000},
        {"type": "input_tokens_per_minute", "value": None},
    ],
)
```